**Incident review: two failed starts while adding email to self-hosted Claude Managed Agents**

An operator was preparing a self-hosted Claude Managed Agents server for risk detection alerts and edited the settings file in stages. The server refused to start twice, each time for a different reason.

*First attempt.* Planning to fill in the addresses later, the operator saved only this:

```yaml
mail:
  username: mailer
```

A lone `username` was enough to block startup. As soon as a `mail` setting other than the password exists, the server needs `mail.host`, `mail.from` and `mail.recipients` as well. A lone `mail.port` would have had the same effect.

*Second attempt.* The operator added the three required values and copied the port, `465`, from another application's mail setup. That value also prevents the server from starting, because STARTTLS is the only way it connects to an SMTP server.

*A third mistake, caught before restart.* The operator then considered writing `smtp.example.com:587` as the host. `mail.host` accepts a hostname or an IP address and nothing more; a port number belongs in `mail.port`. Since an unset `mail.port` means `587`, the line could simply be deleted.

*Final settings file:*

```yaml
mail:
  host: smtp.example.com
  from: cma-server@example.com
  recipients:
    - alerts@example.com
  username: mailer
```

The operator supplied the matching password as `CMA_MAIL__PASSWORD` in the server's environment and restarted. The startup log then contained `risk detection digest email: on`, the line that confirms the email settings are in use. The team's follow-up action was to add the whole `mail` block in a single change on its other servers.